The `ncr-writeup` skill in Anthropic's Claude for Manufacturing plugin tells Claude where to look for the suspect parts on a nonconformance report (NCR). The consolidated workbook is read first. On-hand quantity comes from its `inventory` tab, which has one row per part per location, and parts still at the machine come from `production_output`. In-transit and at-customer quantities are not on `inventory`. Claude is told to read those from shipment records afterwards, using the ERP when it is connected.